# Design Note: Preparing a Slack Channel for Claude Tag

This note sets out how a team can arrange a channel so that Claude Tag, which lets members tag Claude in from Slack, returns useful and finishable work.

**Grant connections generously.** A connection is a tool that an admin links for the channel, like GitHub or Drive. Claude produces more useful results in a channel with more of them, because it can join more sources together. They are scoped to the agent's identity, which means that giving them to a channel does not expose the personal data of anyone on the team.

**Write team knowledge down.** Claude can draw on whatever the team has recorded, including decisions, conventions and postmortems. A decision made in a DM or spoken aloud is invisible to it, so someone should write such decisions down where the team works.

**Expect one thread per task, each with an end state.** Claude runs every task in a thread of its own. That thread closes once someone can confirm the work is done. When a request lacks a verifiable end state, Claude returns an open-ended report, and the thread remains open while the requester decides what to do with it.

**Know when a Slack admin is needed for group mentions.** Members can ask Claude to notify a user group, such as an on-call rotation. If Claude responds with re-approval guidance and doesn't mention the group, the workspace's Claude app is older than a Slack permission that group mentions require. The fix is for a Slack admin to re-approve the app.